**Q: Copying my provider block over to Bedrock for Claude Managed Agents. Which arguments are mandatory there?**

For Claude Managed Agents on Amazon Bedrock, the Anthropic Terraform provider requires `platform`, `aws_region` and `aws_account_id`. The fourth argument in this block, `workspace_id`, is optional:

```hcl
provider "anthropic" {
  platform       = "bedrock"
  aws_region     = "us-east-1"
  aws_account_id = "123456789012"
  workspace_id   = "proj_01AbCdEf23GhIj"
}
```

Check the region before you reuse an old value: `aws_region` has to be one of the AWS regions where Claude Managed Agents is available. On this platform `workspace_id` names an Amazon Bedrock project, and leaving it out gives you the `default` project. If you're copying from a Claude Platform on AWS block (`platform = "aws"`), that's a difference to expect, since `workspace_id` is required there.